Hobbyists on a home-robotics platform expect to see a control script being typed out live. The developer enabled early delivery of arguments on the `upload_script` tool, yet in tests on Claude Sonnet 5.6 and Claude Opus 5.6 the script sometimes lands in one piece at the end. The tool definition includes both of these settings:

```json
"strict": true,
"eager_input_streaming": true
```

The pairing explains the symptom. In the Claude API, `eager_input_streaming: true` normally turns off buffering and validation so that fragments stream as they are generated. On Claude Opus 5.6 and Claude Sonnet 5.6, though, a tool that also sets `strict: true` still has its input checked, and that input can arrive all at once at the end. With both flags on for these models, the interface cannot count on receiving fragments progressively.